A strategy analyst at a venture firm is trying to work out which kinds of companies are buying help with AI adoption and what they ask for now. Anthropic's Caylent case study offers one consultancy's view. It reported that demand for the work of ACE, Caylent's Anthropic Consulting and Engineering practice launched in April 2026, was concentrating among software-intensive enterprises. Caylent's team said these customers' question had changed: "They have stopped asking whether AI belongs in the software development lifecycle and started asking how to operationalize it." ACE responds by embedding forward-deployed teams in customer organizations and running every stage of an engagement on Claude Code. The analyst should record this as Caylent's observation about its own customers.